**ZDR status of Claude's between-tool notes**

Zero data retention (ZDR) eligibility on Claude Platform extends to the feature that returns Claude's notes between tool calls as `thinking` blocks, though not without limits. Covered Models are subject to restrictions, so the answer to "is it ZDR eligible?" is yes with that qualification. The feature in question is progress updates, a beta that is supported on models such as Claude Fable 5.2 and Claude Sonnet 5.6.